The Facebook Ads by Markifact plugin covers reporting as well as ad creation and management. Its Claude marketplace listing says that Markifact's Facebook Ads MCP "pulls Ads Manager reports with breakdowns." Ads Manager here refers to Meta Ads Manager, which the plugin works with for Facebook Ads, including Instagram ads.